An epic is one of five issue types defined in the Canopy build plan, a specification in Anthropic's archived riv2025-long-horizon-coding-agent-demo repository; the others are story, task, bug and subtask. The plan describes an epic as a large body of work spanning multiple sprints. It contains child issues (stories, tasks and bugs), and its progress is calculated from those children. Epics are displayed on the Roadmap timeline, can have due dates for that timeline, and are color-coded for visual identification.